**Q:** A coworker handed me a script that splits token usage by project tag, and it sends a header value I don't recognize. What is it for, and will I need a different method for the dollar figures?

**A:** The value is probably `analytics-usage-cost-2026-08-24`. That is the beta header for reports by project and project tag in the Usage and Cost Analytics API, a feature that is still in beta. You won't need a separate method for cost. The usage endpoint and the cost endpoint take the same group and filter parameters for projects and project tags, so a parameter like this one works on either:

```
group_by[]=tags.claude_project[cost_code]
```

Replace `cost_code` with one of your own tag keys, and leave `claude_project` unchanged.